**Two oddities in VS Code: `/effort` on its own opens the model picker, and a program in my Windows terminal stopped responding to Alt+Y. Related?**

They came in the same release of the VS Code extension, Claude Code 2.1.339 (December 7, 2026), though they're separate changes. Typing `/effort` without a level was changed to open the model picker, which is where the Effort slider is, so you can set the level there.

The Alt+Y issue comes from the shortcut that focuses Claude, which was changed to work from the terminal as well. As a consequence, on Windows, programs running in the terminal no longer receive Alt+Y. If your program binds that key combination, it won't see the keypress.